A cicada life-cycle simulator imports `primes.py` and dies with a syntax error. Its developer worries that an automated repair will regenerate the whole file, or flatten the spacing that Python depends on.

Claude's text editor tool on the Claude API makes targeted edits with its `str_replace` command. Asked to fix a `primes.py` whose loop lacked a colon, `claude-opus-5-6` viewed the file and then sent this input in a `tool_use` block:

```json
{
  "command": "str_replace",
  "path": "primes.py",
  "old_str": "    for num in range(2, limit + 1)",
  "new_str": "    for num in range(2, limit + 1):"
}
```

Both strings begin with the line's four spaces of indentation, and only the trailing colon differs. `old_str` must match exactly, whitespace included. The request alone changes nothing: the application performs the replacement, making sure that it matches exactly one location, and returns the result to Claude.